**Q: I assumed `Content` on `anthropic.SearchResultBlockParam` was just the passage as a string, like `Title`. Go won't accept my string there. What type does it want?**

It wants a slice of text blocks. In the Anthropic Go SDK, `anthropic.SearchResultBlockParam` describes a Claude API `search_result` block, meaning text you retrieved and want Claude to cite. `Source` and `Title` are strings, but `Content` is `[]anthropic.TextBlockParam`, so even a single passage gets wrapped in a one-element slice:

```go
Content: []anthropic.TextBlockParam{{Text: "Send the API key in the Authorization header."}},
```

The outer braces belong to the slice, and the inner pair is one `anthropic.TextBlockParam` with its `Text` field set. If your passage is in a string variable, put that variable after `Text:` in place of the literal.